**What the bootstrap draft said about its own limits**

The bootstrap draft is the threat model that the Claude Cookbook vulnerability detection agent (April 22, 2026, Python Claude Agent SDK) produces from code alone. In the sample run with `claude-opus-4-7`, the draft noted that this approach can enumerate bug classes and entry points but cannot tell who supplies `argv[1]`, the input file path of the `canary` C program, in production. It added that this unknown determines whether the bugs are local problems or primitives for remote code execution.